**Q: I'm new to on-call and heard the oncall-kit can do our weekly handoff. How is that set up?**

The weekly handoff is routine 1 in `templates/routines.md` of Anthropic's oncall-kit, and it is read-only. A routine is a standing prompt that a human pastes into the team's channel. This one asks Claude to run the repo's handoff skill for the past week on a weekly schedule and post the result in that channel:

```
@Claude every {{Monday at 8am {{TZ}}}}, run the handoff skill from the repo
for the past week and post the result here.
```

The curly braces mark placeholders for your own day, time and timezone. The routine sets only when and where the work happens. The handoff skill, a markdown instruction file, tells Claude how to write the handoff.